A bug ticket lands with Deshawn, the on-call engineer for a real-estate listing app: "Live preview hangs, then dumps a paragraph, then hangs again." Streaming is switched on, and the preview shows the arguments Claude writes for a tool that saves listings. He has spent an hour suspecting the proxy.

The pattern matches the default behavior of tool streaming in the Anthropic API. The API validates tool arguments as JSON, and to do so it holds chunks back until a complete, valid top-level key-value pair is ready. A long top-level value, such as a listing description, produces a delay while it is generated and then a burst when all its buffered chunks are released, even with streaming enabled.

If the pauses hurt the experience, Deshawn can enable fine-grained tool calling by setting `eager_input_streaming` to `True` on the tool. That disables the validation, so his code must then handle invalid JSON.